Three savings ideas sit on the whiteboard of a team whose warehouse-inventory assistant reaches Claude through a cloud provider, and nobody has checked whether all three exist there. Step 0 of the `/claude-api cost-optimize` workflow asks which platform the code targets. The possibilities are the first-party Anthropic API, Claude Platform on AWS, Claude Models on Google Cloud (Anthropic managed), Bedrock, Vertex and Foundry. Feature availability varies among them, so the platform filters which cost levers are on the table at all. The team should confirm the platform from the repository, or from whoever set up the integration, and record it with the scope, so that the later ranking contains only levers the platform offers.